After several parallel searches finish, a research director worries that quotes and warning flags will vanish when the scattered notes are merged. The asset-comps skill in the anthropics/life-sciences GitHub repository sets the closing steps of its Research phase to prevent that. Once all research is complete, including any subagents, Claude is told to read the research files and consolidate them into `waypoints/findings.json`, whose schema is in `waypoint-schemas.md`. Every quote, source and anomaly must be carried across.

Any PDFs that subagents listed are handled following Download_Safety. Claude then checks coverage: if Level 1 or Level 2 competitors fall short of their coverage target and the budget allows, it runs targeted searches. A checkpoint with the user comes next, before Phase 3, so the director sees the state of the research first.